**Q: Since we deployed login restrictions, Claude Code won't start for anyone using `ANTHROPIC_API_KEY`. We even supply the key through managed settings. Bug?**

It's intended. When `forceLoginMethod` or `forceLoginOrgUUID` is set, Claude Code blocks at startup any session that authenticates with `ANTHROPIC_API_KEY`, `ANTHROPIC_AUTH_TOKEN`, or `apiKeyHelper`. Under `forceLoginOrgUUID`, Claude Code can't verify which organization such a credential belongs to, so it refuses the credential even when managed settings supply it. Under `forceLoginMethod`, the credential would stand in for the sign-in you required.

If you deployed `forceLoginOrgUUID` with your Claude Console organization ID, remove those environment and helper credentials from the machines. Then have developers run `/login`, which creates a saved API key.